**Q: Honestly, shuttling transcript files between our serverless jobs feels fragile. Stage one of our Claude Agent SDK pipeline analyzes code and stage two acts on it. Do I truly have to resume the same session?**

You don't. Session files are local to the machine that created them, and one option is not to rely on session resume across hosts at all.

Capture the results you need from stage one as application state, such as analysis output, decisions and file diffs. Then start a fresh session for stage two and pass those results in its prompt. This is often more robust than shipping transcript files around.

Should you need the original conversation itself, you can still attach a `sessionStore` (TypeScript) or `session_store` (Python) adapter, or move the session file.